# Side by side: self-contained TypeScript scripts with Deno and Bun in Agent Skills

Reusable logic in an Agent Skill goes into a script in the `scripts/` directory. The script should be self-contained, meaning that it declares its dependencies inline and the agent runs it with one command, without a manifest file or an install step. Deno and Bun both achieve this through the import line.

The Deno version of `scripts/extract.ts`, run with `deno run scripts/extract.ts`:

```typescript
#!/usr/bin/env -S deno run

import * as cheerio from "npm:cheerio@1.0.0";

const html = `<html><body><h1>Welcome</h1><p class="info">This is a test.</p></body></html>`;
const $ = cheerio.load(html);
console.log($("p.info").text());
```

The Bun version, run with `bun run scripts/extract.ts`, changes only the first lines:

```typescript
#!/usr/bin/env bun

import * as cheerio from "cheerio@1.0.0";
```

| | Deno | Bun |
|---|---|---|
| How dependencies are declared | `npm:` specifiers for npm packages, `jsr:` for Deno-native packages | A plain import, auto-installed at runtime when missing |
| Versions | Semver: `@1.0.0` is exact, `@^1.0.0` is compatible | Pinned in the import path, as in `cheerio@1.0.0` |
| Caching | Global, and `--reload` forces a re-fetch | Global: the first run downloads, and later runs are near-instant |

Import specifiers make every Deno script self-contained by default. The limit concerns native code: packages with native addons (node-gyp) may not work, while packages that ship pre-built binaries work best.

Bun runs TypeScript natively and needs no `package.json` or `node_modules`. Its limit concerns location. Auto-install happens only when Bun finds no `node_modules` directory. If one exists anywhere up the directory tree, auto-install is disabled and Bun uses standard Node.js resolution instead.